**Q: Management wants ten speed ideas ranked for our Claude API assistant. We have money for it but no eval yet. Should we start the measured search anyway?**

Not yet. The measured search, which weighs many latency changes against each other in stages, assumes three things:

1. The project has an eval that covers this workload.
2. You want many changes weighed against each other.
3. A budget for measuring is approved or about to be.

You meet the second and third, but the first is missing. All three are required, so with any one absent the right approach is the simpler one of trying one change. An eval built for a different workload doesn't satisfy the first condition either, since it has to cover the one you are tuning.